**Messages from a skill passed as the `claude -p` prompt**

Running Claude Code non-interactively with `/<skill-name>` as the prompt can start a forked skill directly, without Claude making any tool call. In `stream-json` output on v2.1.287 or later, that skill's messages do not appear while it works; they come as one ordered batch after it completes. A parser identifies them by a `parent_tool_use_id` starting with `forked-command-`. Comparing the whole value against the typed skill name is unreliable, since the trailing name may be different, so test for the prefix.